# Change Review: A Proposed Prompt Patch in a Claude Eval Hill-Climbing Round

A team is hill-climbing a Claude-powered app, meaning that each round it applies a change and re-runs a fixed eval with separate train and held-out test cases. The analyzer, which reads failures and proposes edits, submitted this hypothetical change note:

```text
- Rewrote the system prompt after one striking train failure; pasted that case in
- Also reworded an unrelated tool description
- Added "be thoughtful and careful"
- Added a rule based on a test transcript
- Edited a paragraph the app owner marked off-limits
```

**Line 1: reject.** Rebuilding a whole prompt around one failure is the most common way to drive the score down. Cite the traces behind the idea, describe the failing behavior without copying the case's content, and size the edit to the number of cases that show it.

**Line 2: move to its own round.** A round tests one hypothesis about why cases fail. That hypothesis may need edits in several places, which is fine. Unrelated edits are the problem, because afterward nobody can tell which one helped or which one to revert.

**Line 3: delete.** Nothing could falsify this advice. Such sentences pile up unless each round includes a de-fluff pass, and they spend tokens while diluting the instructions that matter.

**Line 4: reject.** The analyzer is limited to train transcripts. The headline score comes from test, and it is credible only while test content has no influence on changes.

**Line 5: revert.** Even if this edit raises the score, it breaks a stated constraint and therefore is not an improvement.